**Slack's identifiers for a channel under another workspace**

When the Anthropic Terraform provider describes where a Claude Tag channel's `environment_id`, `guest_policy` or `instructions` come from, one member points to the channel as it exists under another Slack workspace. It does so with Slack's own identifiers for the channel under that other workspace, collected in a read-only attribute called `slack`. The member that contains this attribute is `slack_grid_channel`, and the `anthropic_beta_claude_tag_slack_channels` data source lists it beneath `items.sources.environment_id`, `items.sources.guest_policy` and `items.sources.instructions`.

```
items.sources.guest_policy
  slack_grid_channel   (Attributes, read-only)
    slack              (Attributes, read-only)
```